# Claude and Android Apps: An Overview

Claude on Android can connect with the system apps on a device, so a conversation can end in an action. From a chat, Claude can draft messages and emails, create calendar events, set alarms and timers, and find locations. The work happens through everyday apps, with no copying and pasting between them.

## How an action is offered

When Claude determines that one of these features would help, it offers automatically. A card or prompt appears inside the conversation, and the user reviews it there and takes the action.

Maps are one example. After a request such as "Show me hardware stores within five miles on a map," Claude can display the suggested places on an interactive map. Tapping a place shows more details, and selecting it opens Google Maps for navigation with turn-by-turn directions.

Health data is another. Health Connect is Android's centralized platform for health and fitness data. Claude can read and analyze that data to help a user understand patterns, follow progress toward goals, and see trends in native charts. Claude is not a medical device and cannot provide medical guidance, so users should always consult a licensed professional.

## Who can use it

All Claude plans support the feature, which works with both native and third-party apps for messaging, email, calendar, alarms, timers, location services and maps. Two exceptions apply:

- **Health Connect** is in beta on Pro, Max and Ultra plans only. It also needs Android 14 or later and is currently limited to users in the US.
- **The location tool** is not accessible to members of Team or Enterprise plans at this time.